**MCP servers in the Claude Code Setup plugin**

The Claude Code Setup plugin lives at `plugins/claude-code-setup` in the GitHub repository anthropics/claude-plugins-official. It contains a skill named claude-automation-recommender, which analyzes a codebase and suggests Claude Code automations. One of the skill's reference files, `references/mcp-servers.md`, catalogs common MCP servers. MCP stands for Model Context Protocol, and the file describes these servers as extending Claude's capabilities by connecting it to external tools and services. The file presents its entries as common servers and instructs Claude to use web search to find others specific to the services and integrations that a codebase uses.

A server can be connected to Claude Code in three ways, which differ in reach. A project config, `.mcp.json`, makes the server available only in that directory. A global config, `~/.claude.json`, makes it available across all projects. A `.mcp.json` that is checked in makes it available to the entire team. The file recommends the third method: committing `.mcp.json` to git gives everyone the same set of MCP servers.

For configuration problems, the file points to a debugging flag that helps identify them:

```
claude --mcp-debug
```

The first server in the catalog is context7, filed under documentation and knowledge. It suits projects built on popular libraries or SDKs, where Claude should code against up-to-date documentation. The examples cover six groups: frontend frameworks (React, Vue, Angular), backend frameworks (Express, FastAPI, Django), ORMs (Prisma, Drizzle), third-party APIs (Stripe, Twilio, SendGrid), cloud SDKs (AWS SDK, Google Cloud) and AI/ML libraries (LangChain, OpenAI SDK). The value that the file claims for context7 is that Claude fetches live documentation instead of relying on training data, which reduces hallucinated APIs and outdated patterns.